**Q: Our Claude Desktop settings live in `HKCU`. I want to add only the download limit in `HKLM`, and I expect Windows to merge the two. Any problem?**

Yes, because Claude Desktop doesn't combine them. While the machine policy (`HKLM`) holds `remoteFileDownloads`, the app applies nothing from the per-user policy (`HKCU`), so your existing settings there would stop taking effect.

Update devices to Claude Desktop 5.1231.0 or later, move everything from the per-user policy into the machine policy, and then add `remoteFileDownloads`, the key that limits downloads from SSH hosts and WSL Code sessions. If the moved settings include an inference provider or bootstrap key, set the same value in your bootstrap response or Enterprise Admin Console too, because one that omits the key overrides the policy's value.